**How do I tell Claude not to write closed questions like "Did you enjoy the project?" when prepping an interview?**

Name what to avoid and then say what you want in its place. The Claude Cookbook notebook that pairs Deepgram transcription with Claude (published April 10, 2024) does this at the end of the system prompt it sends to `claude-opus-5-5` with the Anthropic Python SDK:

```text
Avoid yes/no questions or those with obvious answers. Instead, focus on questions that encourage reflection, self-assessment, and the sharing of specific examples or anecdotes.
```

Two kinds of question are ruled out there: ones answerable with yes or no, and ones whose answer is obvious. The second sentence supplies the target, asking for questions that lead the interviewee to reflect, assess themselves, and tell concrete stories.